**Q: We've got the fine-grained-tool-streaming beta switched on, so every custom Claude tool streams its inputs regardless of per-tool settings, correct?**

No. In the Claude Messages API, a custom `Tool` has an optional `eager_input_streaming` field, and setting it to false disables streaming for that tool even if the fine-grained-tool-streaming beta is active. The field has three states:

- **true:** tool input parameters are streamed incrementally as they are generated, and types are inferred on the fly instead of the full JSON output being buffered.
- **false:** streaming is disabled for this tool, whether or not that beta is active.
- **null (the default):** the default behavior based on beta headers applies.

```json
{
  "name": "write_report",
  "input_schema": { "type": "object" },
  "eager_input_streaming": false
}
```